A custom install name for a Claude Enterprise MCP tunnel on Kubernetes must still contain `mcp-tunnel`. It stands in for the standard name in every step and command of that one install, the namespace included. Choose one if a tunnel stack already runs in the `mcp-tunnel` namespace, or if you want another release name. With Argo CD, also choose one when an Application or an earlier install's namespace has the name already, except when you reuse your files after a compromise.